**Turning Cowork off, or limiting it to some teams**

*How do I disable Cowork? And can I keep it for the research team only?*

These steps apply to Team and Enterprise organizations where Chat and Cowork are separate options:

1. Sign in to Claude as an Owner or Primary Owner.
2. Go to **Organization settings > Cowork** (https://claude.ai/admin-settings/cowork).
3. Under **Cowork**, turn **Enable for your organization** on or off.

That toggle applies to the whole organization, so it can't single out your research team by itself. On Enterprise plans, you can use groups and custom roles to enable Cowork for specific teams.